**Choosing a mix-up defense for an MCP client**

To stop an attacker from making a client attribute an authorization response to the wrong server, OAuth offers two options: give every issuer the client deals with its own `redirect_uri`, or require responses to carry the issuer parameter, `iss`. For the Model Context Protocol (MCP), the recommended choice is the second one. That recommendation was made in SEP-2468, "Recommend Issuer (iss) Parameter in MCP Auth Responses", which was created on 2026-03-25.